**Q: As a department head, I worry about tiers hardening into tracks. I've heard Anthropic's `k12-lesson-differentiation` skill treats social studies groups as temporary and checks them with a real prompt. True?**

A: True. Rule R5 of the skill's social studies reference requires flexible-grouping language in the teacher plan: tier assignments are tied to the evidence from this particular lesson and are explicitly revisable based on what the formative check reveals. They are not static ability tracks. The formative check itself must be a concrete mid-lesson or end-of-lesson prompt that gauges readiness. A tiered exit ticket counts as one, while a direction to "monitor students" does not.